**Binder Gauntlet: how many structure predictors per design?**

At least two. The Binder Gauntlet guide in Anthropic's anthropics/life-sciences repository, summarising the skill's `rubric.md`, says that every kept design in a good run passed at least two structure-prediction programs and also a pose-agreement check, meaning a check that the programs agree on the binder's pose. The report should show the numbers per design and per predictor, so each program's score for each miniprotein is visible. The guide's reason is that a panel screened on one predictor inherits that predictor's blind spots.